A data analyst has a second model review the answers that Claude extracts from inspection reports. The reviews arrive as paragraphs, such as "mostly right" or "this seems fine," and he hunts through them with keyword searches to build a tally.

The reviewing model is an LLM judge, and its decision on one answer is called its verdict. A verdict is only useful if it comes back in a shape code can count. Structured outputs provide that shape. He sends a JSON schema with the request, and the response has to match it. A JSON schema describes which fields the JSON may hold and what can go in each one. Claude Academy's Meridian example eval uses a schema that limits the `verdict` field to `correct`, `incorrect`, or `unknown`, so scoring an eval run means counting three values.